Last month Amara, a graduate student, signed up to contribute to Anthropic's Terraform provider. She now has a second patch ready and two questions: do the terms she accepted reach this later work, and did Anthropic promise anything in exchange?

Both answers are in the Anthropic Terraform project's Individual Contributor License Agreement (CLA) v2.2. The contributor accepts its terms for contributions "present and future" submitted to Anthropic, PBC, so Amara's second patch falls under the same terms as her first. In return, Anthropic makes a commitment about use. The company shall not use the contributions in a way that is contrary to the public benefit, or in a way that is inconsistent with its bylaws. The bylaws that count are the ones in effect at the time of the contribution.